A sales operations lead wants a note-taking bot to sit in her reps' calls with outside customers, and the hosts keep asking a fair question: whose bot is this? Zoom has a credential built for that. The bot-authentication reference in the Meeting SDK skill of the partner-built Zoom plugin for Claude (in the anthropics/knowledge-work-plugins repository) describes the OBF token, short for On-Behalf-Of token. It ties a Meeting SDK bot to one specific user who is present in the meeting. According to the reference, Zoom introduced OBF tokens for accountability and transparency, so that it is clear an SDK app belongs to a specific person in the meeting. In the sales lead's case, the bot would join on behalf of the rep attending the call, and it would be attributed to that rep.